# Layers of outcome in an archive validation

An upload to `POST /v1/organizations/plugin_marketplaces/validate_archive`, the Plugins API endpoint that previews a marketplace synchronization for a Claude Enterprise organization, can be judged at four layers.

**The request.** The body is `multipart/form-data` with exactly one part, `archive`, a file part that has a file name. An additional form field or a repeated part yields `400`, and more than 32 MB yields `413`. The `.zip` itself must use DEFLATE or STORE compression only, with contents at the root or inside one wrapping folder like a Git host's download.

```python
with open("marketplace.zip", "rb") as archive:
    report = client.organization.plugin_marketplaces.validate_archive(archive=archive)
```

**The clock.** Validation may take as long as 120 seconds, so the client (Python above) needs a timeout well beyond that. A run that overshoots is reported as `manifest_error_code: "marketplace_validate_deadline_exceeded"`.

**The manifest.** From here on, failures are data. An archive that cannot be read still produces a successful response with `valid: false`. If the source is unreadable, or `marketplace.json` is absent, malformed or over a limit, `manifest_error` and `manifest_error_code` explain why. `total_plugin_count` gives the number of plugins declared in `marketplace.json`, or `0` when the file was unreadable.

**The plugins.** Two lists in the `plugin_marketplace_validation_report` separate serious findings from mild ones. `plugin_errors` has one `{name, error, error_code}` for every plugin a synchronization would skip; a top-level `bin/` directory, for instance, gives `marketplace_sync_bin_directory_not_allowed`. `plugin_warnings` has `{name, warnings: [{message, error_code}]}` entries, such as `marketplace_sync_plugin_unrecognized_keys` for top-level `plugin.json` keys that are not recognized. Only the first list matters to `valid`: it is `true` given a well-formed manifest and no plugin errors, however many warnings exist.